**We block Google Fonts, and now some Claude artifacts take a while before anything shows up. Our firewall drops those packets silently. Related?**

It can be. An artifact in Claude Desktop or claude.ai that uses a Google Fonts typeface sends requests to `fonts.googleapis.com` and `fonts.gstatic.com`. A silent drop doesn't fail the request right away, and that can delay the page's first render. Change the rule for both hosts to a fast rejection, so the font request fails immediately. You don't have to unblock anything: both hosts are optional, and artifacts render in fallback typefaces when they are blocked. The recommendation concerns how you block, not whether you do.